Claude Tag's usage balance is an amount of money, held in the organization's billing currency, that an Owner funds. Claude Tag, which puts Claude in Slack on Team and Enterprise plans, draws from this balance for the work it does in channels, threads, and group DMs. That work is billed by usage, and adding Claude to Slack brings no per-seat charge. One-to-one DMs from members who have connected a Claude account are the exception, because they run on the sender's own claude.ai account and leave the balance untouched.